**Old testers reappear in the Console after a redirect URI edit**

A list of testers that vanished at launch can come back, with the same names on it, after a developer edits a live Linked billing app's redirect URI and sends the edit to review. During that review the list is editable, and only its members can make new connections, because **Who can link** has returned to **Test users only**. Approval reverses all of this: the Claude Console hides the list, every eligible customer may link once more, and testing cap rules end. Linked billing is a Claude Platform OAuth beta feature.